The memory tool on the Claude Developer Platform is a file-based system that lets Claude store and consult information outside the context window. Claude can create, read, update, and delete files in a dedicated memory directory. That directory is stored in the developer's infrastructure and persists across conversations. Anthropic introduced the memory tool on September 29, 2025, describing its use with Claude Sonnet 4.5, the company's latest model at that date.